**How to fix in-app Google sign-in for Claude Models on Google Cloud (Anthropic managed)**

Claude Models on Google Cloud (Anthropic managed) is the Claude API, operated by Anthropic and billed through Google Cloud. Claude Desktop on 3P can connect to it with in-app Google sign-in, which needs Claude Desktop 19.28495.1 or later. Users click **Sign in with Google Cloud** and finish in their browser, and the sign-in relies on an OAuth client with an ID and a secret.

1. Get the exact error text. For a failed message, click **View details** on the error to reveal Google's response. An error from **Test connection** or from signing in works equally well as a starting point.
2. If the browser shows an "Access blocked" page from Google, verify three things: the OAuth client ID is right, the client's user type includes this user, and your Google administrator has allowed the OAuth client.
3. If you see `Token exchange failed`, compare the client secret with the client ID. The secret has to belong to that same OAuth client ID.
4. If the message is `Claude didn’t get the access it needs`, ask whether the user selected the checkbox on Google's permission page.
5. If you get HTTP 401 or an expired session, have the user sign in again. When the error persists after a fresh sign-in, ask your Google administrator whether a Context-Aware Access rule blocks the OAuth client.

Step 5 is specific to in-app Google sign-in. An HTTP 401 under gcloud sign-in, a credentials file, or a helper script calls for a different check.